**Missing credentials in the Claude Desktop app**

Sessions run by the Claude Desktop app, including the Code tab and Cowork, word a missing credential differently from the usual Claude Code text `Not logged in · Please run /login`. The fix there is to sign in again from the app. The message these Desktop sessions display when no valid credential is available reads `Authentication required · Sign in again to continue`.